**Who decides which engineers can use which workspace on Claude Platform on AWS? I expected a member list per workspace.**

AWS IAM (Identity and Access Management) decides. Adding users to or removing them from individual workspaces is not currently available on Claude Platform on AWS. You grant or deny access with IAM policies that name the workspace's ARN, its AWS resource identifier:

```text
arn:aws:aws-external-anthropic:{region}:{account-id}:workspace/{workspace-id}
```

The last segment is the same `wrkspc_`-prefixed ID that you send in the `anthropic-workspace-id` header.

Membership at the organization level works the same way. Parts of the Admin API are not currently available on this platform, so use AWS IAM rather than the Admin API to manage who belongs to the organization.